A freelancer adapting an example agent trims its configuration, starts a session, and sees it hang with the message `tool 'repl' not owned by this runner`. In the docker-memory demo of Anthropic's claude-quickstarts repository, this is the failure that one setting exists to prevent.

The container's `worker.py` serves a specific toolset, meaning a specific bundle of tools the agent may call. A server-default toolset includes tools the worker does not own, and the session stalls. So the demo's agent, defined in `agents/memory-demo.md`, pins the toolset that the worker serves:

```yaml
tools: [{type: agent_toolset_20260401}]
```

The freelancer's fix is to keep that pin in the agent's frontmatter and run `ant apply` again, which publishes a new version of the same agent.